**Questions and answers: what Anthropic says its buying agent changed**

*What is the buying agent?*
It is an agent that Anthropic's sales team built on Claude Managed Agents to take a prospect from wanting Claude for their company to a completed purchase. Customers choose at the start whether to talk to the agent or to a sales rep. The answers here come from Carl Johnson, a sales development leader at Anthropic, writing on September 30, 2026.

*How did inbound sales change overall?*
Johnson put it this way: "Not long ago, inbound was a queue our team couldn't keep up with. Now it's a conversation any buyer can start at any hour, and our reps spend their time more efficiently."

*Is there an example of a rep whose results improved?*
Johnson pointed to Ojas, an inside sales rep at Anthropic. After the launch of the Buying Agent, Ojas's output of closed won deals, meaning deals that ended in a sale, rose to 2.5x its earlier level.

*Why did his output rise?*
By Johnson's account, the agent let Ojas concentrate on customers who were highly educated and ready, and who needed only some help getting across the line.

*Does Anthropic treat the buying agent as a one-off project?*
No. Johnson called it Anthropic's first step toward agents across the whole customer relationship. At the time of writing, the buying agent was the piece in operation, and the wider use of agents was a direction that he described for the company.